A DevOps specialist wrote a small script that supplies a password on request and pointed `GIT_ASKPASS` at it, expecting Claude Code to use it when fetching a private plugin marketplace from an `https://` address. The script never runs and the clone fails.

For HTTPS clones, Claude Code does not run askpass programs, including one named in `GIT_ASKPASS`. It leaves the user's git credential helper enabled but forbids it from prompting. A credential the helper already stores works, and one it would have to ask for fails. The fix is to store the credential before adding the marketplace. On GitHub, these two commands, run in order, do that:

```bash
gh auth login
gh auth setup-git
```